The `~~project tracker` placeholder in the `performance-review` skill, part of Anthropic's human-resources plugin in anthropics/knowledge-work-plugins, stands for a project tracking tool connected to Claude. When it is connected, the skill tells Claude to pull the work completed and contributions made during the review period, and to reference specific tickets and project milestones as evidence in the review.